Login fails with `invalid_target` each time Amara tests her inventory tool, a Model Context Protocol (MCP) server at `http://localhost:3000/mcp`. The company's login service issues tokens for several internal services, and she registered her server there without its path.

The standard to read is RFC 8707, Resource Indicators, one of the specifications that MCP authorization builds on. In MCP's OAuth flow for HTTP-based transports, the client sends a `resource` value when it opens the authorization URL and again when it exchanges the authorization code. It receives an access token for that MCP server.

Amara should register her server's URL exactly as clients send it, including the path and any trailing slash. Her server should also validate each token's audience (`aud`), comparing it exactly with that URL or with an identifier used for this server only. A shared value such as `api` should be rejected.